**Why can't I find one generic config class for toolset entries in the SDK? I'm trying to disable a built-in tool in Claude Managed Agents.**

The SDKs type these entries by tool. In Claude Managed Agents (beta), the `agent_toolset_20260401` toolset has a `configs` array (`Configs` in C# and Go) for disabling tools or overriding their settings. Each entry belongs to a union with one member for every built-in tool, discriminated by `type` (`Type` in C# and Go). If your SDK takes typed values rather than plain dictionaries or hashes, the array's element type is that union, and you build each entry from the member type for its tool. With dictionaries, as in Python, an entry is simply:

```python
{"name": "web_fetch", "enabled": False}
```